**Q: My API key is in `.env`, so `ant apply` should pick it up when I provision the assistant-ui Managed Agents quickstart, right?**

No, the command does not read `.env`. It needs either `ant auth login` or an `ANTHROPIC_API_KEY` exported in your shell. In the assistant-ui × Claude Managed Agents quickstart (anthropics/claude-quickstarts, `managed-agents/assistant-ui`), the provisioning step is:

```
ant apply --yes agents environments
```

You run it once, and it provisions the agent and the environment into `claude-lock.json`. It requires ant 2.0 or later. The project's CLAUDE.md includes the `--yes` flag because Claude, when it runs the command, has no terminal in which to answer the prompt that `ant apply` shows.